Two kinds of labeled Microsoft 365 content can fall outside an organization's blocklist in Claude. One is content with a sublabel that was never selected: choosing the parent Microsoft Purview label doesn't cover it, and a sublabel added afterward isn't picked up on its own. The other is content that a different Microsoft Entra tenant labeled, because the list matches only the connected tenant's labels. Both limits apply to sensitivity label blocking, in beta for Enterprise plans.